**Q: I'm new to this and a bit nervous. If Superhuman Mail clears unimportant messages out of my inbox, it's deleting them, isn't it?**

It isn't. The feature that clears those messages is Auto Archive, and the Superhuman Mail listing in the Claude marketplace states that it "Moves low-priority emails out of your inbox without deleting them." The emails leave the inbox view, but they are not deleted.

Auto Archive applies to low-priority mail, and it is one of three features that the listing names for staying on top of email. Auto Labels separates what needs a reply from what is FYI, and Auto Drafts prepares replies in your own voice.